A fitness-studio franchise runs a class-scheduling bot on Claude, and each franchisee is a child organization. To save effort, its developer points Anthropic's checking tool at one shared progress file for every franchisee. The first run works, and the second exits with status `2`.

The tool is `axt-verify`, the open-source verifier for the Access Transparency transparency log (beta, for eligible customers). Status `2` covers a state file that belongs to another origin, the string identifying one organization's log. Although a parent-organization key can read every enrolled child's log through the Compliance API, each child needs a separate verification with its own state. That means one run per franchisee, each with its own `--org` UUID and `--state` file.

Exports need the same separation. In `axt-verify events FILE`, an event whose `organization_uuid` differs from `--org` fails, so split a combined export by organization and verify each part with its own `--org`.